**Is tying our AWS account to our Anthropic organization something I can try out and undo if it turns out we don't need it?**

You can't undo it yourself, so decide before you start. Linking takes work in two places. You work in Anthropic's Verification Portal at https://portal.anthropic.com, where you identify the AWS account, Google Cloud project, or Azure subscription. An admin of that cloud account then runs a short setup in your cloud, which grants Anthropic verification access. The result is called a linked cloud account. Removing the verification access later leaves the account linked. To unlink it or move it to another organization, you contact your Anthropic account team or Anthropic support.